Running a Claude Enterprise MCP tunnel Helm install at the tunnel client limit calls for rollouts in which an old pod stops first and its replacement starts afterward. The cost is highest for a single replica: no connection exists while the rollout runs, and the outage continues if the new pod fails to connect. A `RollingUpdate` with `maxSurge: 0` and `maxUnavailable: 1` produces this order. It goes in `values.yaml` as `strategy`, beneath the `gateway` key that's already there, followed by applying the change:

```yaml
gateway:
  strategy:
    type: RollingUpdate
    rollingUpdate: {maxSurge: 0, maxUnavailable: 1}
```